**I thought Claude's web search results were limited to text, links and static pictures. Is that all it can show?**

That list is missing one thing: Claude can also display interactive content in search results. With web search enabled, a response can carry conversational text with direct citations and source links, images selected from Bing-powered results, and interactive content as well.

Web search is the feature that lets Claude search the internet for up-to-date information, and it works with supported models such as Opus 5.5 and Sonnet 5.5. The Claude Help Center article "Visual and interactive content" covers the interactive side in detail: https://support.claude.com/en/articles/13641943-visual-responses-and-interactive-widgets